If you want to inspect the plan that an advisor model gives the executor model through the Claude Messages API's beta advisor tool, the choice of advisor decides whether you can. Encrypted advice is readable by the executor but not by your code. Check first that the executor allows a plaintext pairing, since certain executors pair only with encrypting advisors. Where it is allowed, set the tool's `model` to a plaintext advisor like `claude-opus-4-8`.